**Is there something from Anthropic for handling production outages with Claude, and where does it live?**

Yes. The incident-response skill is part of the Engineering plugin in Anthropic's GitHub repository `anthropics/knowledge-work-plugins`, in the file `engineering/skills/incident-response/SKILL.md`. Its stated job is to manage an incident from detection through postmortem, which covers triage, communication, mitigation and a blameless postmortem at the end. The Engineering plugin is designed primarily for Cowork, Anthropic's agentic desktop application, and it also works in Claude Code. These two commands install it:

```bash
claude plugin marketplace add anthropics/knowledge-work-plugins
claude plugin install engineering@knowledge-work-plugins
```